**`resources[]` on a Claude Managed Agents session**

`resources[]` is the session field in Claude Managed Agents that attaches external material to a session. It accepts three resource types:

```
memory_store
file
github_repository
```

The types differ in timing. Memory stores and repositories attach only when the session is created. A repository's token can be rotated later, but mounting a different repository means starting a new session. File resources are more flexible, because they can be added or removed while the session is running.